**Why Slack Built Its AI Features on Claude**

Slack, a Salesforce company, is the subject of one of Anthropic's customer case studies. The study lists Slack as a large software company in North America, calls it "the agentic work operating system," and describes Anthropic as a key AI collaborator. Slack's AI features run on Claude models, which it reaches through the Claude Platform. The study speaks of Claude models in general and names no particular version.

The reasoning starts from the kind of data Slack holds. Billions of messages and files pass through the platform each day, and this material is unstructured. Anthropic's account is that Slack picked Claude for its capability in human-like understanding and nuanced conversation analysis, and that Claude models are equipped to turn the daily flow into knowledge that people can find and act on.

Two technical advantages are singled out. The first is an extensive context window, meaning the amount of text a model can take in at once. The study credits this with Claude's ability to work through lengthy discussions and to give user interactions a personalized tone and format. The second is Anthropic's commitment to safety and compliance, which the study says solidified the partnership. Slack's AI solution must satisfy the security and data protection needs of every customer, large enterprises above all.

Ananya Helmich, VP of Software Engineering at Slack, put Slack's view this way: "Anthropic has been instrumental as we've built our AI solution." She added: "The exceptional quality and high performance of Claude models empower us to build AI-driven solutions that truly make a difference for our customers."